**Q: Did Claude give Prosper Global the same severity grade every time for the same case?**

Not at first. The team behind CARM, Prosper Global's Community Accountability Reporting Mechanism, initially found that Claude sometimes changed its severity grade when the same feedback case was run again. The team responded by refining the grading definitions and the guidance it provided to Claude. After that change, the system produced more consistent and accurate classifications. This account comes from the Claude for Nonprofits case study on Prosper Global, which describes the team's own testing and does not state which Claude model version was involved.